**Q: What does `enforced_spend_limit_reached` mean? Saw it in a Claude Messages API error body.**

It means your organization has reached the monthly spend cap of its usage tier. On the Claude Messages API, that condition comes back as HTTP 429, and the value `enforced_spend_limit_reached` appears in the field `error.details.error_code`. That field is how you separate a spend-cap 429 from one caused by exceeding requests, input tokens or output tokens per minute.

Once the error body is parsed into a Python dict named `body`, the check looks like this:

```python
details = body["error"].get("details") or {}
is_spend_cap = details.get("error_code") == "enforced_spend_limit_reached"
```

When `is_spend_cap` is true, don't queue another attempt. Retrying this 429 fails until access resumes, and the response has no `retry-after` header.